**I inspected the `budget_reached` idle event looking for the final cost, since I assumed that's where it gets reported. What am I missing?**

Look one event earlier. When a Claude Managed Agents session pauses at its spend cap, the final cost is reported in a `session.usage` event, which immediately precedes the `session.status_idle` event whose stop reason is `budget_reached`. Hold on to the latest usage event as you read, as in this TypeScript SDK loop over the session's open event stream:

```ts
let lastUsage
for await (const event of stream) {
  if (event.type === 'session.usage') lastUsage = event
  if (event.type === 'session.status_terminated') break
  if (event.type === 'session.status_idle' && event.stop_reason.type !== 'requires_action') {
    if (event.stop_reason.type === 'budget_reached') console.log(lastUsage)
    break
  }
}
```

The session stays paused until you change or remove its `budget`.